**Why does the `anthropic` Python package ship its own HTTP client classes? What would I lose by passing my own to `http_client`?**

The SDK's default timeouts and connection limits are what's at stake. `DefaultHttpxClient` and its async counterpart `DefaultAsyncHttpxClient` exist so that you can customize the HTTP layer and still preserve those defaults, which is why they're the right values for the `http_client` argument and a raw `httpx2.Client` is not. A client from the `httpx` package must never be passed: since version 1.0 the Anthropic Python SDK is built on `httpx2`, and `httpx` objects are rejected or fail at request time.

```python
from anthropic import Anthropic, DefaultHttpxClient

client = Anthropic(
    http_client=DefaultHttpxClient(proxy="http://my.test.proxy.example.com"),
)
```